`request_body_encoding_invalid` and `request_body_encoding_unsupported` are two HTTP 400 codes that the Claude Messages API (`POST /v1/messages`) returns for problems with a request's `Content-Encoding`. With `request_body_encoding_invalid`, the request body is not valid for the encoding it declares. With `request_body_encoding_unsupported`, the declared `Content-Encoding` is one that the API does not support.